`https://code.claude.com/docs` uses P-384, which makes it a test target for the Claude API's change to P-384 certificate keys. Request that URL with the same client, proxy, and TLS settings that you use for Claude. If the TLS handshake fails with an error such as `wrong curve`, enable TLS 1.3, which is the recommended fix, or enable the P-384 curve, named `secp384r1`.